**Our machines run under an AWS role and nobody has an Anthropic login. Can `ant` still reach Claude Platform on AWS, and how are its requests authenticated?**

It can, with `ant` 1.42.0 or later (newer for `ant apply`), and `ant auth login` doesn't apply on that platform anyway. Once the AWS region and workspace ID are set, the CLI sends its requests to the AWS gateway and signs them with SigV4, using whatever the AWS default credential chain finds: `AWS_PROFILE`, SSO, environment keys or a role like yours.

The alternative is an API key generated in the AWS Console. Set it as `ANTHROPIC_AWS_API_KEY` or pipe it to `--aws-api-key-stdin`. Note that `ant beta:worker` doesn't read these AWS settings.